Is the prompt cache actually being hit? With the Claude Java SDK, the answer comes from the token usage returned on each response. One way to check is to send a request with a cached system prompt twice and log the cache figures of both responses. The figure for cache creation comes from `response.usage().cacheCreationInputTokens()`, and the one for cache reads comes from `response.usage().cacheReadInputTokens()`.

```java
for (int i = 0; i < 2; i++) {
    Message response = client.messages().create(params);
    System.out.println(response.usage().cacheCreationInputTokens()
        + " / " + response.usage().cacheReadInputTokens());
}
```